A greenhouse controller keeps its settings and scripts in text files, and its developer wants one place in the code that decides what to do when Claude asks to read, change or add a file. With the Claude API's text editor tool (`str_replace_based_edit_tool`), every call names its operation in `command` and its target in `path`, so a single Python function can route them all:

```python
def handle_editor_tool(tool_call):
    input_params = tool_call.input
    command = input_params.get("command", "")
    file_path = input_params.get("path", "")

    match command:
        case "view":
            # Read and return file contents
            pass
        case "str_replace":
            # Replace text in file
            pass
        case "create":
            # Create new file
            pass
        case "insert":
            # Insert text at location
            pass
```

The argument `tool_call` is a `tool_use` block, Claude's request to run the tool, taken from a Messages API response. Both lookups default to an empty string. The developer replaces each `pass` with the real file operation.